**Q: In Cowork, `git fetch` on my GitHub repo just says the connection closed, and Git LFS gives an `Authorization error`. Neither message mentions a block. What's going on?**

A: These are the two blocked-command errors in a Cowork task that don't say why they failed. Where `github.com` is download-only, SSH remotes (`git@github.com:`) and Git LFS are blocked. With an SSH remote, `git` reports a closed connection for both fetch and push, and Git LFS reports an `Authorization error`.

To clone or fetch, use the repository's `https://github.com/` URL instead of the SSH remote. Pushes are blocked over HTTPS too, so run them in a terminal on your own computer. The download-only limits don't apply when the network setting is **Any website** (individual plans) or **All domains** (Team and Enterprise).